The Parameter Fixation Strategy reference, part of Anthropic's bio-research plugin, sets out four common strategic choices for a research project. In each one a single parameter is fixed, meaning it must stay, and others float, meaning they could change. Fixing the system lets question and tool float. Fixing the question lets system and tool float. Fixing the tool lets system and question float. Fixing the application lets system and tool float.